A repository listed in the anthropics/claude-plugins-community marketplace can drift in two ways. It may be deleted or made private, so that it stops resolving at all, which the `owner-liveness-sweep` action reports as `repo_missing`. Alternatively, a rename or transfer may leave a redirect, so that its canonical `nameWithOwner` differs from the listed owner. That second case calls for a review or refresh of the listed URL, and the sweep reports it as `repo_moved`.